**Q: I've always assumed you have to quit Claude Code and restart it to change models. Is there a quicker way?**

There is: Claude Code lets you change the model while a session is running. Type the following in your session:

```
/model
```

A menu appears, and you choose a model from it. The change takes effect immediately. On the Pro, Max, and Ultra plans, Claude Sonnet 4.6 stopped appearing in the Claude Code model list as of December 17, 2026, and Anthropic recommends Claude Sonnet 5.5 instead. Team and Enterprise plans were not affected by that removal.